Viktor is building an internal dashboard for his company's Managed Agents work. He wants events to arrive in increments, lists that he can page through backward and a notification on his server about agents and deployments. He updated Anthropic's command-line tool on 2026-06-30, got version 1.13.0 and found none of this.

A second release came out that day. Version 1.14.0 of the `ant` CLI, also dated 2026-06-30, added API support for five Managed Agents items:

- event delta streaming
- agent overrides
- reverse pagination
- vault credential injection scoping
- agent and deployment webhook events

Event delta streaming, reverse pagination and the webhook events match the three things on Viktor's list. He should install `ant` CLI 1.14.0 or later and pin by number, because the shared date does not distinguish 1.13.0 from 1.14.0.